**I'm new to this. We call Claude through bedrock-runtime, and a teammate mentioned that a safety check can make a request come back successful but empty. Which of our models could that apply to?**

Your teammate is describing a classifier refusal: a safety classifier declines the request, and you get HTTP 200, `stop_reason` set to `refusal`, and no answer or only part of one.

On Amazon Bedrock (bedrock-runtime), classifier refusals are available in the Messages API for these 11 models:

- Claude Fable 5.2, Claude Fable 5.1 and Claude Fable 5
- Claude Mythos 5.2 and Claude Mythos 5.1
- Claude Opus 5.6, Claude Opus 5.5 and Claude Opus 5
- Claude Sonnet 5.6 and Claude Sonnet 5.5
- Claude Haiku 5.5

Error handlers and automatic retries won't catch these responses, because the status code signals success.